**`organization_binding_mismatch` and `end_user_binding_mismatch`**

`organization_binding_mismatch` is the `reason` on a `thinking_dropped` entry when the removed block was created under a different organization and the requesting organization is not one of its additional organizations. An organization here is an Anthropic organization, an AWS account or a Google Cloud project. `end_user_binding_mismatch` applies when the block was created for a different end user, or was removed by the consumer-organization binding. The beta Messages API returns these entries in `input_transformations` when the request sends `anthropic-beta: thinking-binding-controls-2026-08-01`.

```json
{"type": "thinking_dropped", "path": "messages.1.content.0", "reason": "end_user_binding_mismatch"}
```